**Q: I inherited an account that has a "Priority Tier commitment" on the Claude API. What does that actually include?**

It has four parts. The first is an allotment of input tokens per minute, and the second is a separate allotment of output tokens per minute. The third is the length of the commitment, and the fourth is the particular model version it covers.

Priority Tier is the service tier whose requests the Claude API handles ahead of all others. The two per-minute numbers matter for each call: Anthropic assigns a request to Priority Tier based on whether your organization has sufficient input and output capacity, and otherwise the request runs at the standard tier. New commitments can't be bought, but an existing one stays usable through its contract end date.